Tired of maintaining a header-building function, a developer at a ticket-resale site wants a ready-made client for administering Claude in Slack. Her backend is TypeScript, and a teammate's batch jobs are in C#.

The Claude Tag API, in beta for Claude Enterprise organizations only, is exposed by the SDK under `client.beta.organization.claude_tag`, with these spellings by language:

| Language | Entry point |
| --- | --- |
| TypeScript | `client.beta.organization.claudeTag` |
| C#, Go | `client.Beta.Organization.ClaudeTag` |
| Java | `client.beta().organization().claudeTag()` |
| PHP | `$client->beta->organization->claudeTag` |
| Rust | `client.beta().organization().claude_tag()` |

For terminal work, the `ant` CLI offers the endpoints under `ant beta:organization:claude-tag`. Her header function becomes unnecessary for `anthropic-version` and `anthropic-beta`, because both the SDK and the CLI send those two for the caller.